A workshop facilitator clicks the button that splits participants into small groups, and the custom Windows app shows error 6. Kofi, who wrote the app, needs to know what went wrong.

Breakout rooms are abbreviated BO in the Zoom Windows Meeting SDK. The Zoom plugin's troubleshooting guide for v6.7.2.26830 lists their error codes:

- 0 `BOControllerError_NULL_POINTER`: BO controller is null, SDK not initialized
- 1 `BOControllerError_WRONG_CURRENT_STATUS`: incorrect current status
- 2 `BOControllerError_TOKEN_NOT_READY`: token is not ready
- 3 `BOControllerError_NO_PRIVILEGE`: no privilege
- 4 `BOControllerError_BO_LIST_IS_UPLOADING`: BO list is uploading
- 5 `BOControllerError_UPLOAD_FAIL`: BO list upload failed
- 6 `BOControllerError_NO_ONE_HAS_BEEN_ASSIGNED`: no user assigned to a BO
- 100 `BOControllerError_UNKNOWN`: unknown error

Error 6 means nobody had been assigned to a room. Kofi should also note that 0 in this family is itself an error.